Running custom functions, searching documents by meaning, and turning plain English into SQL are three separate jobs when Claude works with Databricks, and Claude Academy's setup assigns each to its own server and connector. Unity Catalog functions come through the Functions Server. Semantic search over indexed documents and datasets comes through the AI Search Server. Natural language to SQL translation, limited to a single Genie Agent (the newer name for a Genie Space), comes through the Genie Agent Server.